**Design note: should a coding agent get Claude Haiku 5.5 subagents?**

*Proposal.* A coding agent runs on Claude Opus 5.5 at `medium` effort, and the team wants a lower cost per attempt. One option is the orchestrator strategy, in which the stronger model runs the loop and delegates bulk work. Multiagent orchestration in Claude Managed Agents supports it: define an orchestrator agent, define the subagents available to it, and set a model for each.

*Evidence.* Anthropic tested this pairing on an internal coding benchmark on Claude Managed Agents. Claude Haiku 5.5 subagents plus a short delegation prompt reduced cost per attempt by 32%. The pass rate fell by about 4 percentage points, with a 95% interval of 1.3 to 7.1. A blend of `low` and `medium` effort with no subagents would land at about the same pass rate for that cost. The subagents were an alternative to lowering effort and not an improvement on it.

*Related result.* On earlier models, work that formed one dependent chain, or fit a single context without a long cost tail, always favored the orchestrator's model alone at lower effort. Anthropic saw this on DeepWideSearch and the harder BrowseComp set, and independent external work agrees.

*Plan.*

- Sample tasks from production logs in proportion to real traffic, use passing tests as the outcome check, and record cost per task beside the score.
- Run the model tiers across effort levels and plot score against spend.
- Add subagents only if that curve reveals a gap that effort cannot close, then repeat the suite. The pairing must beat the single model's whole curve.
- Shadow the winner on part of the traffic before cutover, and continue running the suite.